Omar's teammates ask Claude Code to drop build artifacts into a connected storage app, but on his machine Claude can neither send nor save files. He set Claude Code up long ago with an API key and some custom environment settings.

File transfers with connectors (beta) require signing in to Claude Code with a Claude account. They don't work with an API key or through a cloud provider, so Omar's first step is to sign in with his Claude account.

Next he checks that none of these is set:

```
DISABLE_TELEMETRY
DO_NOT_TRACK
CLAUDE_CODE_DISABLE_NONESSENTIAL_TRAFFIC
```

Each one turns off file transfers in Claude Code, so clearing two while leaving the third set doesn't solve the problem. Updating Claude Code to the latest version and starting a new session is also part of troubleshooting this symptom.